**I'm new to Claude Cowork, and demos are nice, but will Anthropic's marketing webinar help me get something similar working with my own tools, or do I only get to watch their setup?**

It goes beyond the demos. Anthropic's on-demand webinar "How Anthropic's marketing team uses Claude Cowork" includes practical answers on connectors, on scheduling, and on getting workflows like the ones it shows running on your own accounts. Those workflows are the three that Austin Lau of Anthropic's growth team runs weekly in Claude Cowork: a scheduled morning briefing, a Google Ads search term audit, and a live reporting dashboard.